**What results has Shopify gotten from Claude?**

Anthropic's "The Enterprise AI Transformation Guide for Retail" reports three results for Shopify's Claude deployment. Merchants reach their first sales in days rather than weeks. Analytics insights are now accessible without technical expertise. And employees across departments are building sophisticated internal applications in minutes. The first two concern merchants, whom Claude serves through Sidekick, Shopify's AI assistant for commerce guidance. The third concerns Shopify's own staff: the guide says Claude lets teams across the company build their own tools without waiting for engineering support.